**A reference written on Monday, an update shipped on Friday**

Suppose a lead agent in Claude Managed Agents (beta) is created on Monday and names a testing agent without saying which revision to use. The testing agent's newest revision on Monday is version 2, so the reference resolves to 2. On Friday the testing agent reaches version 3, and the lead agent is still tied to 2. The choice of "latest" happened once and was not repeated. This is how a `predefined_agents` reference with no `version` behaves until the lead agent is updated with that list.